Claude Platform on AWS and Claude Models on Google Cloud (Anthropic managed) share a setup pattern for Enterprise Frontier Safeguards (EFS), which is in beta. On both, you turn EFS on for a workspace, and choosing that workspace's storage and key is part of the same setup. The storage is customer-owned storage, a bucket in your own cloud account.